**Q: Do I need separate scopes for adoption reports and token cost reports on an Enterprise Admin API key?**

No, a single scope, `read:analytics`, covers both analytics APIs. Through the Claude Enterprise Analytics API, it reads reports on engagement, adoption, cost and usage. Through the Usage and Cost Analytics API, it reads reports on token usage and cost.

If your reporting job also needs data from another API, the same key can hold further scopes. For example, `read:analytics` can sit alongside `read:spend_limits`, which reads each member's spend limit through the Spend Limits API. The audit scope `read:org_audit` is no substitute, since it doesn't cover the analytics APIs.